A construction-bidding software vendor has Anthropic's approval to extend a safeguards beta to its customers. It keeps customer traffic in one organization and an employee wiki assistant in another, and a new engineer can't tell which workspaces log Anthropic staff access or whether both organizations behave alike.

They don't. The log is Access Transparency, which records Anthropic personnel access to the data it covers and can't be turned off once on. For a company that offers Enterprise Frontier Safeguards (EFS, in beta) to its customers, different Access Transparency rules apply only in the organization that carries the customers' traffic. That holds on Claude Platform, Claude Platform on AWS and Claude Models on Google Cloud (Anthropic managed). The wiki organization keeps its platform's usual per-workspace triggers. To learn which organizations and workspaces have Access Transparency, the engineer asks the Anthropic account team.